**Briefing for Claude Team and Enterprise Admins: Provisioning Skills**

Skills teach Claude repeatable workflows. Since Anthropic's announcement of December 18, 2025, admins on the Claude Team and Enterprise plans can provision skills centrally for the entire organization, working from Admin Settings.

*What happens after provisioning.* A skill that an admin provisions is switched on by default for all users. The default is not a lock: each user can still toggle individual skills off if they choose to.

*Why Anthropic built it this way.* According to Anthropic, the arrangement gives an organization consistent, approved workflows across its teams, and at the same time leaves individual users room to customize their own experience.

*Partner skills are included.* Admins are not limited to skills written in-house. Partner-built skills from the Claude skills directory can also be provisioned across the organization. Anthropic's point is that teams then get immediate access to workflows for tools they already use, with no custom development needed.

*A prerequisite to check.* Skills require Code Execution and File Creation to be enabled. Users in the Claude apps find the skills directory and enable skills under Settings > Capabilities > Skills.

In practice, an admin's rollout involves confirming that Code Execution and File Creation are on, choosing the skills to provision in Admin Settings, and keeping in mind that users retain the option to turn any single skill off.